**Q: At what point in a migration do I run the gap inventory prompt from Anthropic's Claude Code Migration Kit?**

Run it in Step 1, once a draft rulebook exists. The prompt is `prompts/02-gap-inventory.md`, and its prerequisite is a committed draft `RULEBOOK.md`. The order matters because the gap inventory records what the rulebook's defaults won't cover, so the defaults have to be written down first. The inventory itself is a table of the sites where the target language demands something that the source language let developers keep in their heads. You don't design its layout yourself: `templates/inventory.tsv` in the kit defines the columns.